**Failed workload authorization grant tests**

Workload authorization grant tests in self-hosted Claude Managed Agents run in a fixed order: a working tool call with the grant's vault, a call with no vault, an unknown agent, a disallowed scope, and a log check. A failure at any point leads to the same procedure. Fix the cause, wait 5 minutes, and repeat every step in new sessions. Agents shouldn't rely on the grant, which is a beta feature, until that full rerun is done.